**Troubleshooting: Legacy ZDR doesn't appear in a new internal organization**

*Context.* Your company offers Enterprise Frontier Safeguards (EFS, in beta) to customers, and you created an internal organization, the separate organization for staff use of Claude, in the Verification Portal. You expected it to receive Legacy zero data retention (Legacy ZDR) from the organization that carries customers' traffic.

*Check the current state.* Switch to the internal organization in the Claude Console and reload its Data retention page (platform.claude.com/data-controls/retention). The field to read is **Policy for new workspaces**. It changes from **Anthropic managed** to **Legacy ZDR** when the copy has taken effect.

*Possible cause 1: the conditions for a copy weren't met.* The copy applies when the customer-traffic organization has Legacy ZDR for the whole organization, and it happens only if the EFS terms were accepted before the internal organization was created.

*Possible cause 2: something stopped the copy.* Three actions stop it if taken before Legacy ZDR is on:
- setting up EFS in the internal organization,
- setting up a customer-managed key there,
- turning off Anthropic Human Review.

*What to avoid while waiting.* If the portal said that it copies ZDR, don't send requests from the new organization yet, because anything sent before Legacy ZDR is on is retained. This affects only the new organization, and your others are unaffected.

*Next step.* If Legacy ZDR doesn't turn on, ask your Anthropic account team.